Stripe's biggest challenge in adopting AI coding assistants such as Claude Code was educational rather than technical, according to Anthropic's customer case study. Engineers initially came to the assistants with unrealistic expectations, treating them as replacements instead of collaborators. Scott MacVicar, who leads Stripe's developer infrastructure team, put it this way: "People think it is a replacement for themselves and then don't quite give it the right amount of context."